Update Session Resource (Managed Agents beta) on Google Cloud, Anthropic managed, is reached through `claude.googleapis.com`, with the project and workspace ID written into the path. The bearer token comes from `gcloud`. Only `github_repository` resources currently support token rotation.

```bash
curl https://claude.googleapis.com/v1/projects/$ANTHROPIC_GOOGLE_CLOUD_PROJECT/locations/global/workspaces/$ANTHROPIC_GOOGLE_CLOUD_WORKSPACE_ID/invoke/v1/sessions/$SESSION_ID/resources/$RESOURCE_ID \
    -H 'Content-Type: application/json' \
    -H 'anthropic-version: 2026-10-21' \
    -H 'anthropic-beta: managed-agents-2026-04-01' \
    -H "Authorization: Bearer $(gcloud auth application-default print-access-token)" \
    -d '{
          "authorization_token": "ghp_exampletoken"
        }'
```